# Running Claude Code from a script or CI hook

A pre-commit check, a CI (continuous integration) hook, or a shell pipeline needs a command that does its job once and prints its output. Claude Code, Anthropic's coding agent, provides this through the `-p` flag:

```bash
claude -p "the test in [file] is flaky, figure out why"
```

Two sources of credentials work for such a run: the session you are already logged in to, or an API key in `ANTHROPIC_API_KEY`, which is the better choice for CI. The printed result can be piped into another tool.